At a theater's box office, a seating helper is stuck waiting on a tool call to move a group booking when the manager decides to abandon the change. The developer needs to know what state the helper is left in after a stop.

With Claude Managed Agents (beta, header `managed-agents-2026-04-01`), the helper is a subagent whose session thread is blocked on `requires_action`. The Python call to stop it is:

```python
client.beta.sessions.events.send(
    session.id,
    events=[{"type": "user.interrupt", "session_thread_id": thread.id}],
)
```

The interrupt closes each pending tool call with an error tool result reading "Tool execution was interrupted before completion. Please retry." It then re-emits `session.thread_status_idle` with `stop_reason: end_turn` directly, and the model is not sampled. For a workflow run's thread, an interrupt shouldn't be relied on to close pending calls.